The S&P Global tear-sheet skill, in the partner-built plugin within Anthropic's anthropics/financial-services repository, states in Data Integrity Rule 10 that no S&P Global tool returns executive or management data. Claude must not populate management names, titles or biographical details from training data, and if a template contains a management section, Claude omits it entirely. Ownership structure, meaning institutional holders, insider % and PE (private equity) sponsor, may be included only if the tools return it, gated with "data permitting."